**pdftk in the research-agent `pdf` skill**

pdftk is one of the command-line tools listed in the `pdf` skill of the research-agent demo in Anthropic's anthropics/claude-agent-sdk-demos repository. The skill marks it as a tool to use if it is available, and shows three operations with it. The `cat output` form joins PDFs into one file, `burst` splits a PDF, and `rotate 1east` rotates a page and writes the result to a new file.

```bash
# Merge
pdftk file1.pdf file2.pdf cat output merged.pdf

# Split
pdftk input.pdf burst

# Rotate
pdftk input.pdf rotate 1east output rotated.pdf
```